**The `iss` claim in Enterprise Managed Auth**

The `iss` claim names the issuer of an identity assertion, the signed JWT that Claude presents to a connector's authorization server under Enterprise Managed Auth (auto-connect, on Claude Team and Enterprise plans). The server must refuse an assertion whose `iss` no workspace has registered, a workspace being a customer's tenant in the developer's product. That rule covers an `iss` that differs from a registered issuer only in its path. An `iss` that a workspace once registered and then removed or replaced must be refused as well.